**Q: I've worked with analytics tools for years and mostly care about funnels and journeys. I believe the Contentsquare plugin for Claude has tools for computing both. Correct?**

That's correct. The tool list for the Contentsquare plugin in the Claude marketplace includes `computeFunnel` and `computeJourney`. They are two of six tools whose names start with "compute." The other four are `computeSiteMetrics`, `computeImpact`, `computePageComparison` and `computePageGroupMetrics`. Between them, the six names point to site-level metrics, funnels, impact, journeys, page comparisons and page group metrics. These compute tools are part of a set of 21 tools that the Contentsquare plugin lists in total, alongside top-error, top-page, search and recommendation tools.